Diego commuted by train in the autumn of 2025 and often thought of small code changes for his hobby weather dashboard while his laptop was at home. He had an iPhone and wondered whether he could work with Claude on code from it.

He could try. As part of the research preview of Claude Code on the web, announced on October 20, 2025, Anthropic made Claude Code available in its iOS app. The stated purpose was to let developers explore coding with Claude on the go.

Anthropic attached a caution to the mobile release. It wrote, "It's an early preview," and said that it hoped to quickly refine the mobile experience based on user feedback. What Diego found in the iOS app at that time was an early version that Anthropic meant to keep improving.